**Showing Claude's reply live in a Rust terminal app**

*I'm writing a little command-line chat tool with the Claude API Rust SDK, and I want that typewriter feel where the words show up as they come in. What should my printing code look like?*

Three pieces make up the pattern: import `std::io::Write`, print each text delta (an incremental piece of the reply) with `print!("{text}")`, and flush standard output right after.

```rust
use std::io::Write;

let mut stream = client.messages().create_stream(params).accumulate().await?;
while let Some(event) = stream.try_next().await? {
    if let Some(text) = event.text_delta() {
        print!("{text}");
        std::io::stdout().flush()?;
    }
}
```

Keep `std::io::stdout().flush()?` inside the `if let` block, directly after `print!`, so that every piece is pushed out as it arrives. The `Write` import at the top goes with that `flush()` call.